`GetVideoCanvas()` and `GetVideoPipe()` are the two routes to a participant's video on `IZoomVideoSDKUser`, the participant object of the Zoom Video SDK for Windows. The canvas method returns an `IZoomVideoSDKCanvas*` for video that the SDK renders. The pipe method returns an `IZoomVideoSDKRawDataPipe*` that gives raw YUV frames. Shared content has a matching pair, `GetShareCanvas()` and `GetSharePipe()`, with the same return types. The Zoom plugin's Windows API reference writes all four with a capital G.

```cpp
IZoomVideoSDKUser* user = session->getMyself();
IZoomVideoSDKCanvas* canvas = user->GetVideoCanvas();
IZoomVideoSDKRawDataPipe* pipe = user->GetVideoPipe();
```